Three friends argue over lunch about which of them would suit a role leading Claude gatherings in their town. Marcus moderates a busy online server, Leila uses Claude's tools hands-on every day, and Oyelaran is the one who keeps teaching everybody else.

Anthropic describes three profiles for Claude Community Ambassadors, its local community leaders, and each friend resembles one. Community builders bring people together: they organize meetups, lead local groups, or hold a visible presence on Discord, Reddit or X. Technical users have hands-on experience with Claude Code or Claude Cowork and can help others get started and go deeper. Claude advocates are excited about Claude and Anthropic's mission, help others learn and give honest feedback. Anthropic encourages people who are active in their community and want to go further with its support to apply.